**Stop reasons, and who handles them in a Go tool loop**

A response from the Claude API carries a stop reason, which the Go SDK exposes as `StopReason`. In a program that uses tools, some piece of code has to read it and decide what happens next. That code is either the SDK's beta tool runner, `BetaToolRunner`, or a loop that the developer writes.

Two situations show what the runner takes on. The first is `pause_turn`, returned when a server-side tool reaches its iteration limit and the request must be re-sent to continue. The runner resumes from it without help, so the application contains no resume logic. The second is a response that hits `max_tokens` partway through a tool call. The runner leaves that cut-off call unexecuted.

A hand-written loop carries the whole cycle itself, in four steps:

1. Declare every tool as a `ToolParam`.
2. Inspect `StopReason` on the response.
3. Execute the requested tools in application code.
4. Return their outputs to Claude as `tool_result` blocks.

Pauses become part of step 2. The loop compares the value with `anthropic.StopReasonPauseTurn` and re-sends the request, and once a response has a container, every later request includes its ID.

The runner is the recommended choice for Go tool use. Writing the loop is the route for three needs: a person has to approve a tool call before it runs, the application requires custom logging, or tools execute only under certain conditions. Async tools also require a manual loop, though they follow their own pattern instead of these four steps.